**Q: When I give Claude Code a long refactor I end up checking back every few minutes to see if it's done. Can it just ping me?**

It can. Configure a Stop hook in Claude Code to send a desktop notification when a long task completes. With that in place you can start the refactor, step away, and be notified once it has finished.

If you set one up, consider telling your team. The Claude Code champion kit, a Claude Help Center guide for engineers promoting adoption, gives the Stop hook notification as an example of a reusable technique: write a short post saying what the hook does and put the configuration in the thread so others can use it.